At a warehouse-automation company, an engineer's launch script forwards environment variables into a container for each agent job. The per-job credential arrives empty, because he expected it to be set already, like the session ID.

In the spawn script setup for self-hosted Claude Managed Agents (beta), `ant beta:worker poll --on-work` hands the claimed work item to the script as JSON on standard input. The item can carry a `secret` that Anthropic issues for that session, and the worker in the sandbox authenticates with it. The script has to read the field and export it before launching the sandbox:

```bash
#!/bin/bash
ANTHROPIC_WORK_SECRET="$(jq -r '.secret // empty')"
export ANTHROPIC_WORK_SECRET
```

After the export, `-e ANTHROPIC_WORK_SECRET` on `docker run` passes the value in. These lines run on the poller host, so that machine needs `jq` installed. The secret should go only to that session's sandbox and never into logs.